**Aren't release notes just for humans?**

*I leave them as "automated build" in our Plugins API uploads on Claude Platform. A reviewer flagged it as a reliability problem, which sounds like a stretch.*

Your reviewer has a point. After a failed upload, you identify your own work by `created_by`, matching your key's `api_key_id`. When several runs share one key, or you don't know that ID, you also compare the version's `release_notes` with what you uploaded. Identical text on every build cannot separate one run from another, so give each build its own value. When the thing you are checking is a plugin, as after a failed Create a plugin request, read `release_notes` on the version that the plugin's `latest_version_id` names.